Kwame, a high-school history teacher, added Firefox Control from the Claude marketplace so that an AI assistant could help him sort lesson-research tabs, then wondered whether anything else was needed. The plugin's listing carries a note that answers him: the extension requires a separate Firefox add-on component. Adding the plugin on the Claude side is only one half of the installation. The other half is the add-on, which lives on Mozilla's add-ons site at this address:

```
https://addons.mozilla.org/en-US/firefox/addon/browser-control-mcp/
```

The listing tells users to start by installing that add-on. Its settings page then supplies a secret key, which Kwame pastes into the Firefox Control extension's configuration to finish connecting the two parts.